A Model Context Protocol (MCP) client or server can send a message whenever it needs to if the pair is linked by two streams on one machine. Client messages go into the server's standard input, `stdin`, and server messages come back through standard output, `stdout`. This two-stream arrangement is how MCP's stdio transport moves messages.